**Two Authorization values, one request**

While debugging a rejected download, Kwame notices that `Authorization` is defined more than once in his Claude Code plugin setup. The marketplace's `url` source sets it, and so does the entry for a plugin distributed as an `archive` zip. He needs to know which token the registry actually receives.

Claude Code sends a single value for any header name that is set twice, chosen by two rules:

- If the name is set on both the marketplace `url` source and the plugin entry in `marketplace.json`, the plugin entry's value is sent.
- If the name appears in `headers` and in the output of the `headersHelper` command in the same place, the command's value is sent.

In Kwame's case the registry sees the plugin entry's token, so that is the one to check. Entry-level headers and `headersHelper` both require Claude Code v2.1.238 or later.